**Why a Java tool definition has no name argument**

Developers looking for the place to type a tool's name in the Claude Java SDK will not find one when they use the tool runner, the beta feature that automates the tool-calling loop. The name is computed: the SDK takes the name of the class that describes the tool's inputs and rewrites it in snake case, meaning lowercase words joined by underscores. Passing `GetWeather.class` to `BetaRunnableTool.of` therefore produces `get_weather`, and `CalculateSum.class` produces `calculate_sum`.

```java
BetaRunnableTool getWeather = BetaRunnableTool.of(
    GetWeather.class,
    input -> BetaToolResultBlockParam.Content.ofString("Sunny"));
```